The pipeline draft for a language-school enrollment bot changes into a `ci/` subfolder and then syncs the parent folder wholesale. The repository also contains sample projects and cluster manifests unrelated to Claude Managed Agents.

Both choices need correcting. A CI job runs `ant apply` (the `ant` CLI, version 2.18.0 or later) from the directory that holds `claude-lock.json`, the committed record of resource IDs, which is normally the repo root. It also names the resource directories that the project actually has. A walk of `.` descends to any depth and applies look-alike files elsewhere in the repository, such as a sample's `environment.yml` or a Kubernetes `deployments/` folder.

This project has only agents and environments, so the pull-request step, run from the repo root, is:

```sh
ant apply --dry-run agents environments
```